**Q: People on my team keep saying our MCP research tool is "frozen" when Claude calls it, but it always returns eventually. Why does it feel broken, and what's the fix?**

The tool feels broken because it is silent. When Claude calls a Model Context Protocol (MCP) tool that takes time to complete, such as one that researches a topic or processes data, users typically see nothing at all until the operation finishes. From their side, a tool that is working and a tool that has stalled look identical, which is frustrating.

MCP logging and progress notifications address exactly this gap. The server sends log messages and progress updates while the tool is still running, and the client application displays them, so users can see that the work is moving forward.